An error on the very first command of the AWS CLI request for Amazon Bedrock zero data retention (ZDR) isn't always a failure. If the error is `FeatureEnabled`, the account already has the feature that the command tries to turn on. The command is `aws iam enable-outbound-web-identity-federation`, and the feature is outbound identity federation. A company setting up ZDR for its end customers enables it so that Anthropic can get confirmation from AWS of who owns the account.